**`modelSettings` and `effortLevel` in Claude Code settings**

`modelSettings` stores an effort level for each model, and `effortLevel` supplies the default for models that have no level of their own. `effortLevel` takes `low`, `medium`, `high`, or `xhigh`:

```json
{
  "effortLevel": "high"
}
```

Neither key accepts `max`. Ultracode, the setting that has Claude orchestrate dynamic workflows, uses a separate `ultracode` key. In the user settings file, a top-level `effortLevel` is ignored for Opus 5.5, Sonnet 5.5, Haiku 5.5, Fable 5.2, and newer models.